# Design note: the four parts of a Claude Cowork project

A project in Claude Cowork is a workspace for a single stream of work. It holds four parts, and they can be sorted by who creates them. The user can set up instructions, scheduled tasks and context. Claude builds memory.

**Instructions** are the user's standing directions for this project.

**Context** tells Claude what material to work from. It consists of one or more folders or links, and access extends to every conversation in the project.

**Scheduled tasks** are recurring runs owned by the project. Typical cases are a status pull on Fridays, a brief before a meeting and a rollup at the end of the month. The user creates them from a conversation inside the project, and each run takes place with the project's context.

**Memory** is the part that the user doesn't write. It is whatever Claude learns from the conversations held in the project, and it grows over time as work goes on.

Context and memory are easy to confuse, since both give Claude knowledge about the work. Context is material that the user points to, while memory comes out of the conversations themselves. In a project for a client account, the folder of meeting notes and deliverables is context. What Claude picks up while discussing the account is memory.

Memory is the difference that projects make. Each conversation in a project adds to what Claude knows about that work, so a later task begins already holding the client's situation, the decisions made last week and whatever is still open.